Developers who want to know which rules bind a plugin or connector once it is listed for Claude users have two documents to read. No listing in Anthropic's directory falls outside them: plugin bundles and MCP connectors alike are covered. One is the Anthropic Software Directory Terms, and the other is the Software Directory Policy, both hosted on support.claude.com.